**Am I remembering right that "Think like a team of ten" came from someone at Pendo talking about Claude Code?**

You are. The line comes from Zain Lakhani, Pendo's Chief AI Officer, and the full version is "Build like an engineer. Think like a team of ten." He used it to sum up his account of how Pendo's employees work with Claude Code. In the same answer of Anthropic's customer Q&A, Lakhani called the pace of progress among Pendo's strongest adopters "stunning" and said it makes the company's people feel powerful. His reason was that a full dev team isn't needed to build something useful.